# Decision guide: can your team take on an Anthropic Directory listing?

Use these questions before submitting an MCP server, Skill folder, plugin, app, or other software, container, or data ("Software") to an Anthropic directory, repository, surface, or similar offering ("Directories"). Each one reflects a commitment in the Anthropic Software Directory Terms, so a "no" is something to resolve before you submit.

**Can you vouch for the Software's normal use?** You warrant that the Software, and its ordinary, intended use, comply with all applicable laws and regulations and do not violate Anthropic's Software Directory Policy.

**Can you accept the indemnity?** For any claims, damages, or liabilities that arise from or relate to your Software or users' interactions with it, you agree to indemnify Anthropic and hold it harmless.

**Are you comfortable with testing and metadata sharing?** Submission authorizes Anthropic to review and test the Software. Anthropic may also collect and use functional metadata about it to improve the Anthropic Services, and may share that metadata with its users.

**Can you sustain the work after launch?** If Anthropic includes the Software, you must continue implementing and maintaining quality and security standards consistent with the Software Directory Policy. Falling short may get the Software removed from some or all Directories.

**Will someone track changes?** Two separate documents can change. The Software Directory Policy may be updated from time to time, and your standards must match it as updated. The Software Directory Terms can be modified at any time without prior notice, and you accept the revised terms by continuing to submit or maintain Software in one or more Directories afterward.